**Who's the Anthropic marketer who automated weekly updates for sales reps, and where did he write about it?**

That is Adam Ward, a field marketer on Anthropic's marketing team. Anthropic published his article on August 24, 2026, under the title "How an Anthropic field marketer uses Claude Code to send weekly personalized updates to every sales rep." In it, Ward describes using Claude Code to turn one weekly sales report into a personalized Monday briefing for every account executive he supports. The piece is written in the first person and follows the project from his old manual routine through a pilot with one sales team to a rollout across sales.